**If I connect Padlet to Claude, could it end up seeing or editing boards I don't have rights to?**

According to its Claude marketplace listing, no. The Padlet connector runs every action against the Padlet account of the authenticated user and respects Padlet's permission model. The listing states that it "can only see and change what the signed-in user could see and change in Padlet itself." In practice, a board you cannot open in Padlet stays out of the connector's view, and a setting you lack permission to change in Padlet is one the connector cannot change for you either.